**Q: We rolled Claude Code out on our Enterprise plan last quarter, and my boss keeps asking whether people really use it. I care less about dollars than uptake. What can I show her?**

Show her the Claude Code analytics dashboard at claude.ai/analytics/claude-code, which serves Claude for Teams and Enterprise plans. It's the adoption view, reporting daily active users, sessions and contribution metrics. The contribution data can be exported as a CSV if she wants it in a spreadsheet.

Should the conversation turn to money after all, that's a different tool: the spend report in org analytics gives estimated spend by user and model.